**I bumped the tool type to `code_execution_20260120`. That alone makes Claude's Python session stateful across API calls, correct?**

Not by itself. The version is one of three requirements for keeping interpreter state, such as variable bindings, between code execution requests on the Claude API:

1. The tool version is `code_execution_20260120` or later.
2. Programmatic tool calling is in use, meaning code in the sandbox can call your request's other tools.
3. The later request reuses the container by passing back an earlier response's container ID.

All three must hold together. Check your model too. Claude Haiku 4.5 accepts the newer tool types, but programmatic tool calling and the REPL state persistence that depends on it aren't available on that model, so there the newer versions behave like `code_execution_20250825`.